An aquarium's ticket-lookup tools run with a signing authority that the developer made himself. He figured he could leave the old one in service until its final month and treat it as a safety net during the swap.

A Claude Enterprise MCP tunnel has a 90-day threshold that rules this plan out. When you supply the certificate authority (CA) and its key, the tunnel's setup component issues every server certificate for 90 days, so it refuses a CA that expires sooner than that.

The threshold also limits the safety net. Going back to the old CA after a replacement means running setup with it again, which is possible only while that CA is active and has more than 90 days remaining. He should finish the replacement more than 90 days before the old CA's expiry date.